Acting on one person in Claude Enterprise (claude.ai) requires their user ID, which a member listing returns. In the Python SDK, with `ANTHROPIC_API_KEY` set to your Admin API key:

```python
client = anthropic.Anthropic()

users = client.organization.users.list(limit=20)

for user in users:
    print(f"{user.id}: {user.email} ({user.role})")
```

The Admin API endpoint for listing and for email lookup is `GET /v1/organizations/users`. To read that person, send `GET`; to change their role, `POST`; to remove them, `DELETE`, each to `/v1/organizations/users/{user_id}`. Holders of the administrative roles (`owner`, `membership_admin`, `primary_owner`) are off limits for changes and removal via the API.